**Q: I never write docs from Claude Code, only spreadsheets from the Sheets template. Safe to switch off the Claude Docs connector?**

Leave it on. Claude Code does let you disable the `claude.ai Claude Docs` connector by itself, without touching your other claude.ai connectors, but the name hides a dependency. The Sheets template, one of the artifact templates on a claude.ai account that Claude Code can fill in for you, needs that same connector, because Claude writes the content of both Docs and Sheets through it. Turning it off is reasonable only if you use neither template from Claude Code. If you already disabled it, turn it back on before asking for something like a shared task spreadsheet.